An automated review left three remarks on Yusuf's search-indexing change, and his pull request won't clear. He thinks one remark is mistaken and wonders whether he can simply close it.

His **Claude Approvals** check is titled **Held by Code Review's findings**. With that title, Claude Approvals expects him to fix the findings that Code Review posted on the pull request and then push.

There is a second path for some people. If the `findings` list in the repository's policy names Yusuf, he can resolve the findings' threads. The policy file is `.claude/approvals.yml`. Resolving the threads isn't guaranteed to release the hold, though. If the **Claude Approvals** check is still held after he resolves them, he needs to push a fix.